**Unquoted paths and Maven in the Windows sandbox**

Since `mvn` expands its arguments variable without quoting, a settings path with spaces or launcher-special characters cannot simply be quoted. The Anthropic Sandbox Runtime's Windows alpha handles this by substituting the path's 8.3 names, and when even those contain such characters it leaves the variable out and records the reason under `env_withheld` in `srt-win profile status`. Maven before 3.9 requires `-s` directly on the command line instead. The variable is `MAVEN_ARGS`, returned by `windowsProfileReadEnv` in the form:

```
-s <settings.xml> -Dsettings.security=<settings-security.xml>
```